**Code Mode with agent teams in Claude Code 2.1.326**

Code Mode gained support for agent teams in version 2.1.326 of Claude Code, Anthropic's agentic coding tool. From that release it can be turned on while agent teams are enabled. Users who had already turned Code Mode on see a change of behavior: their sessions with teams on now start in Code Mode. Permission checks inside Code Mode were improved in the same version, so more sandboxed commands ask first or are refused.